**What follows the Modernization Brief**

The Modernization Brief, produced by the code-modernization plugin's `modernize-brief` command, leads to a defined next step: once the user approves it, Phase 1's command is run. Each phase in the brief has a `Command:` line naming exactly one build command, written in this shape:

```
Command: /code-modernization:modernize-transform | -uplift | -reimagine      (exactly one)
```

The command listed for Phase 1 is the one that comes next, and only after explicit approval.